An onboarding script at a financial-reporting vendor registers each new client with Anthropic, sleeps for thirty seconds, and moves on to the AWS work. The vendor serves Claude through Amazon Bedrock. Its developer would rather test a real signal than trust a timer.

In Enterprise Frontier Safeguards (EFS), which keeps retained prompts and responses in customer-controlled storage, that registration is a user profile identifying the end customer to Anthropic. After creating it, a platform must wait for Anthropic's approval before going on. Retrieving the profile shows where approval stands. With the Anthropic Python SDK, where `profile_id` is the `uprof_` ID:

```python
client = anthropic.Anthropic()

profile = client.user_profiles.retrieve(profile_id)

print(profile.programs)
```

The field to check is `programs.efs.status`, spelled `Programs.Efs.Status` in C# and Go. The script should continue to creating the client's Bedrock project only once that value is `active`.